`api.md` is the file in the Anthropic Rust SDK repository (`https://github.com/anthropics/anthropic-sdk-rust`) that holds the SDK's method signatures. For Claude Managed Agents, which is beta, it is the place to check names such as `client.beta().agents()` and the `BetaManagedAgents*` types. A related detail for another language: the Anthropic C# SDK is delivered as a NuGet package.